**Q: Will dropping effort stop Claude Sonnet 5.5 from writing tests and docs nobody requested?**

Don't count on it. When coding, Claude Sonnet 5.5 tends to add tests, documentation, and small supporting files that match your repository's conventions at every effort level, and more so at higher effort. The change you requested stays close to what you asked. To limit the extras, put this paragraph in your system prompt:

```text
When the work the user asked for is done and checked, stop and report. Don't add features, tests, files, docs, or refactors that weren't asked for. If you think one would help, mention it at the end instead of doing it.
```

At `xhigh` and `max` effort, it reduces these additions and makes changes smaller overall.